Eight teams contribute plugins to one shared collection at Fatima's engineering consultancy. When the zipped collection fails its trial check, she removes plugins one at a time to find the culprit.

The report from Validate Plugin Marketplace Archive (`POST /v1/organizations/plugin_marketplaces/validate_archive`, Plugins API) already names it. Its `plugin_errors` array holds one entry for each plugin that a synchronization into claude.ai would skip entirely. A sample entry has three fields:

```json
{
  "error": "error",
  "error_code": "marketplace_sync_plugin_missing_manifest",
  "name": "name"
}
```

Entries are keyed by the plugin's name in `marketplace.json`, so Fatima can send each `error` and `error_code` to the team that owns that `name`. `marketplace_sync_plugin_missing_manifest` is one example of an `error_code`. The Plugins API serves Claude Enterprise organizations only; Claude Platform (Claude Console) organizations and organizations with HIPAA readiness enabled are excluded.